**Door `compaction` on `session.append`**

`compaction` is the door by which the output of `/compact` reaches `session.append` in Claude Code, starting with version 2.1.333. A door here is the named route by which content arrives at `session.append`, and mods (extensions that hook Claude Code's events) can match on it. The change is a breaking one: mods that match what `/compact` prints on door `command` are broken by it.